A contractor inherits a ferry operator's passenger-messaging code with no handover notes and can't tell which Google Cloud offering each service uses to reach Claude. The SDK client name settles it, because each offering has its own:

| Language | Claude Models on Google Cloud (Google managed) | Claude Models on Google Cloud (Anthropic managed) |
| --- | --- | --- |
| Python, TypeScript | `AnthropicVertex` | `AnthropicGoogleCloud` |
| C# | `AnthropicVertexClient` | `AnthropicGoogleCloudClient` |
| Go | `vertex.WithGoogleAuth()` | `googlecloud.NewClient()` |
| Java | `VertexBackend` | `GoogleCloudBackend` |
| PHP | `Anthropic\Vertex\Client` | `Anthropic\GoogleCloud\Client` |
| Ruby | `Anthropic::VertexClient` | `Anthropic::GoogleCloudClient` |
| Rust | `vertex::Client` | `google_cloud::Client` |

A Java service that uses `GoogleCloudBackend` is on the Anthropic managed offering, while a Rust one built on `vertex::Client` is already Google managed. To move a service to the Google managed offering, install the package that provides the Vertex-named client and swap the right-hand name for the one beside it.